**Briefing: On-demand compaction on the Claude API**

*What was announced.* On September 14, 2026, Anthropic announced on-demand compaction for the Claude API. Compaction means summarizing the messages of a conversation so that the summary can stand in for them. With the on-demand version, an application decides for itself when a conversation gets summarized, instead of waiting until the conversation hits a limit.

*Status and availability.* The feature was announced as a beta. It is offered on select models on the Claude API, so it does not cover every model. Using it involves the header `compact-2026-09-04`. The date inside that header name differs from the announcement date of September 14, and the two should not be confused when writing the header.

*How a summary is requested.* The application sends `compaction` as a top-level parameter in its request. In response, the API returns a signed compaction block. That block is a summary of the messages the application sent.

*Timing.* Two aspects of timing matter here. The application picks the moment at which the summary is made, and the compaction request itself can run in the background.

*Names to remember.*

- Feature: on-demand compaction, in beta
- Header: `compact-2026-09-04`
- Parameter: `compaction`, at the top level of the request
- Result: a signed compaction block summarizing the messages sent